**Choosing a credential for a job that creates or archives tunnels**

A deployment job that manages MCP tunnels on Claude Platform (research preview) cannot rely on an Admin API key, whichever tunnel operation it calls, because the endpoints do not take one. The job needs an access token obtained through Workload Identity Federation, and the token needs a specific permission, the scope named `workspace:manage_tunnels`. This applies to Claude Platform only; Claude Enterprise tunnels use separate tunnel credentials.